The `document` content block is how the Anthropic Python SDK hands Claude a PDF or text file that is already stored in the Files API. It goes inside the `content` list of a user message, and its `source` has type `"file"` plus the `file_id` returned by the upload.

```python
{
    "type": "document",
    "source": {"type": "file", "file_id": uploaded.id},
    "title": "Q4 Report",
    "citations": {"enabled": True},
}
```

Here `uploaded` is the result of `client.files.upload(...)`. Both `title` and `citations` are optional. The Files API needs no beta header with SDK 0.124.0 or later, and it is unavailable on Amazon Bedrock and Google Vertex AI.